**Q: Where's the raw log of a Claude Code conversation? Subagents too?**

Each conversation is saved at `~/.claude/projects/<project>/<session>.jsonl`. That file contains the messages, tool calls and tool results, plus the system prompt, tool definitions and parameters of the requests Claude Code sent to the model.

Subagents get their own transcripts, in the same format, in a folder named after the parent session:

```
~/.claude/projects/<project>/<session>.jsonl
~/.claude/projects/<project>/<session>/subagents/
```

Neither is permanent. Claude Code deletes the session transcript once it is older than the `cleanupPeriodDays` retention setting (30 days by default), and the subagent transcripts are removed together with the parent transcript when it ages out.